Instructions planted in a web page could end up in a memory note, so Claude Desktop on third-party (3P), from version 20.12914.0, has a Claude model on the organization's inference provider examine each note before Claude saves it in the Claude tab. The provider receives the entire note, and the check counts toward the user's token limit. Failing notes are not written. A provider error, or a check still unfinished after 10 seconds, lets the note be saved regardless. To stop that fallback, an administrator sets `skillScanningEnabled` to `true`.